**Q: On the response side, where do I find the Auto mode verdicts and tool call IDs my gateway has to preserve for Claude Desktop?**

The location depends on whether the response streams. The model provider's verdicts, its decisions on each Auto mode action, arrive in `safeguard_results`. When streaming, that field sits in the `delta` object of the `message_delta` event; in a non-streaming response, it's at the top level. The `id` of each `tool_use` content block shows up in the `content_block_start` events when streaming, or in the `content` array of a non-streaming response. Your LLM gateway has to pass both `safeguard_results` and those IDs back to Claude Desktop unchanged.